Casting everything to text is a habit in a camping-gear rental app's codebase. Its checker for Anthropic access events calls `str()` on the profile ID, which turns a missing value into `"None"` and would wave a number through.

The Access Transparency transparency log on Claude Platform (beta) treats an optional leaf field strictly. A leaf is the canonical record hashed for each event, and `user_profile_id` is the optional field of leaf version `0x02`. What the Compliance API's Activity Feed serves decides among three outcomes:

```python
value = event.get("user_profile_id")
if isinstance(value, str):
    leaf["user_profile_id"] = value   # "" counts as a string
elif value is not None:
    raise ValueError("reject this event")
# omitted or null: the leaf gets no such key
```

A string enters unchanged, the empty string included. An omitted or `null` value creates no key, so an optional field is never `null` in a leaf. Any other JSON value means rejecting the event.